`ant beta:sessions:events list` returns the events of a Claude Managed Agents session in Anthropic's `ant` CLI. Combined with `--transform 'content.0.text' -r --format json`, it prints the text from the first content block of the events, with `SID` holding the session ID. Watching the session live is done differently: open `ant beta:sessions:events stream` before sending the message, since the stream delivers only events emitted after it opens.

```sh
ant beta:sessions:events list --session-id "$SID" --transform 'content.0.text' -r --format json
```